The "start" component of FDE App, a Claude marketplace plugin billed as a Forward Deployed Engineer for a company, is the one that begins the work. According to the plugin's listing, start sets up the company, takes the first evidence and shows a first useful result. That evidence can be a few sentences, a call transcript, SOPs (standard operating procedures) or an export.